**Getting Anthropic's command-line tool onto your machine**

Your operating system determines how to install Anthropic's CLI for the Claude API. Mac users who manage software with Homebrew can run:

```bash
brew install anthropics/tap/ant
```

On Linux, inside Windows Subsystem for Linux (WSL), or on a Mac where you prefer a script, download the installer with curl and pipe it to `sh`:

```bash
curl -fsSL https://platform.claude.com/install/ant.sh | sh
```

Both routes give you the tool named `ant`.